**Claude Code Action: one comment per run of work**

Claude Code Action, the GitHub action published as `anthropics/claude-code-action`, configures Claude to update a single comment instead of creating new ones. Everything Claude reports goes into that comment: progress updates while it works and the final results when it finishes. Checkboxes inside the comment show how far each task has progressed. The reason for this design is to avoid cluttering the discussion on a pull request or issue.